Claude Managed Agents (beta) has the status "not eligible" for zero data retention, abbreviated ZDR. The agent toolset, its set of built-in tools such as `bash`, `read` and `web_fetch`, falls under the same status. There is one exception: self-hosted Managed Agents under Legacy ZDR. Managed Agents sessions are stateful resources whose transcripts persist until you delete them.